To put a service account into a workspace with a chosen role through the Claude API, an administrator needs an OAuth access token scoped to `org:admin`, because an Admin API key will not be accepted. With that token, the request is a `POST` to `/v1/organizations/workspaces/{workspace_id}/service_accounts` carrying the desired `workspace_role`. The beta endpoint that handles this operation is named Create Service Account Workspace Member.